Contract questions in the Claude for Healthcare plugin are processed on the user's machine by a component that makes no network calls itself, apart from one caveat: the OCR in the liteparse extractor fetches a tesseract language file on first use. This component owns the database and the extraction of documents, and all reads and writes go through its typed tools. It is a local MCP server that ships with Anthropic's plugin as `servers/documents/src/index.mjs`, and it serves as the engine of the Contract Reasoning skill.